**Q: Our platform team lives in Helm, so I assumed I need a chart even to experiment with Claude's MCP tunnels. True?**

No chart is needed for an experiment. The shortest path for local testing of MCP tunnels is Docker Compose with manual credential provisioning, and Anthropic's quickstart uses that combination. In practice you copy the tunnel's domain and token from the Claude Console yourself, generate the certificates with OpenSSL, and upload the CA certificate by hand.

Helm becomes relevant at the production stage. Two guides cover production deployments, Deploy with Helm and Deploy with Docker Compose, so your team can pick up the Helm one after the local test. Since MCP tunnels on Claude Platform are a research preview, request access before starting.